To keep Claude from writing files or running commands and leave it no choice but to ask the user questions, an app on the Claude Agent SDK can shrink the available toolset to the clarifying-question tool alone. The SDK's AskUserQuestion HTML previews demo, written in TypeScript, takes this approach by listing one name in the `tools` option:

```ts
tools: ["AskUserQuestion"], // only this tool is available
```